**Product manager here, not much of a coder. Engineering wants to adopt "fine-grained tool streaming" for our report-drafting feature on the Claude API. What problem does it solve, and what's the catch?**

It shortens the wait before a large tool parameter starts to arrive. When Claude passes something long to a tool, such as a document or a block of code, standard streaming buffers and validates each parameter value on the server first. Fine-grained tool streaming skips that step and forwards the input while Claude is still generating it. The first fragment of your report reaches the client sooner, which is what latency-sensitive applications need.

The catch lands on your engineers. Since the API neither buffers nor validates the input in this mode, the text may not be valid JSON. Their code has to collect the fragments and guard the parse.